A managing partner is ready to approve practice-specific AI tools but has two questions for her IT director. Where will the lawyers actually use them, and can an agent's draft go out the door without an attorney seeing it?

Anthropic's Claude for the legal industry guide answers both. Each legal role it lists, such as Commercial Legal, Litigation Legal, or IP Legal, can run as a plugin in Claude Cowork and the Microsoft 365 add-ins for desktop use. Cowork is a desktop application where Claude works across local files and connected apps. The add-ins, from the Microsoft Marketplace, put Claude inside Word, Outlook, Excel, and PowerPoint. In this desktop use the plugins run with a human in the loop: lawyers stay in the workflow, reviewing and approving the agent's outputs before anything moves downstream.